**There's `claude-opus-5` and `claude-sonnet-5`, so `claude-haiku-5` completes the set, right?**

No. The current Claude catalog has no plain version 5 Haiku, and sending an ID built by analogy risks an API error. The 5-series Haiku is Claude Haiku 5.5, called as `claude-haiku-5-5`.

Four families do have a plain version 5 model:

- `claude-fable-5`
- `claude-mythos-5`, for verified organizations only
- `claude-opus-5`
- `claude-sonnet-5`

Each of these four is Active, with a 1M-token context window and a max output of 128K tokens. Claude Haiku 5.5 has those same two limits, so it can sit beside them in a workload sized for 1M in and 128K out.